**What must be supplied to create a Managed Agents deployment**

Creating a deployment in the beta Managed Agents of the Claude API means answering four questions: which agent to deploy, which environment configures the container, what each session receives first, and what people should call the deployment. The answers go in `agent`, `environment_id`, `initial_events` and `name` in the body of `POST /v1/deployments`, and none of them can be skipped. An empty label is too short, because `name` takes 1 to 256 characters. A spend ceiling (`budget`) and the asynchronous tool setting (`async_tools`) may both be left out.